**Prompting Claude Fable 5.1 for less dense prose**

*What instruction makes Claude Fable 5.1 easier to read, and where does it go?*

Define the anti-pattern for the model. It is called mannered prose: replacing a direct, literal statement with metaphor and flourish, such as writing "a dial worth turning" for "a parameter worth varying." A full instruction explains that such phrases show off the writer, cost the reader effort and bring in unintended connotations, and tells the model to use a literal phrase whenever one exists.

In a Claude API request, a user message is the preferred location, and the system prompt is the alternative. A one-line form also tends to work:

```text
Please remove all mannered prose.
```